# Briefing: what the callbacks deliver in the Zoom Video SDK for Windows

Several objects in the Zoom Video SDK for Windows reach an app only through callbacks, which are functions the SDK calls when an event occurs. This briefing follows the Windows API reference in the partner-built Zoom plugin.

**`onUserShareStatusChanged`** delivers an `IZoomVideoSDKShareAction`, which controls subscription to a remote share. It has `subscribe()` and `unSubscribe()`, plus `subscribeWithView(hwnd, aspect)` and `unSubscribeWithView(hwnd)` to start and stop rendering into a window handle (HWND). `getShareCanvas()` returns an `IZoomVideoSDKCanvas*`, `getSharePipe()` an `IZoomVideoSDKRawDataPipe*`, and `getShareType()` a `ZoomVideoSDKShareType` such as screen or window.

**`onChatNewMessageNotify`** hands over an `IZoomVideoSDKChatMessage`. From it the app reads the ID (`getMessageID()`), sender (`getSendUser()`), receiver (`getReceiverUser()`), text (`getContent()`) and time (`getTimeStamp()`, a `time_t`), along with the flags `isChatToAll()` and `isSelfSend()`.

**`onRawDataFrameReceived(YUVRawDataI420* data)`** and **`onRawDataStatusChanged(RawDataStatus status)`** are overrides on a class the app writes itself, derived from `IZoomVideoSDKRawDataPipeDelegate`. The first processes each raw YUV frame, and the second handles the data turning on or off.

**`onUserJoin`** carries a warning. It passes the list of joining users, but their video may not be ready yet. Calling `GetVideoCanvas()->subscribeWithView(hwnd, aspect, resolution)` there causes Error 2 (Internal_Error). The reference calls this a critical rule and directs the subscription to **`onUserVideoStatusChanged`** instead.